A reviewer who gets a threat list needs to see where each bug lives, what it endangers and how probable it is. The Claude Cookbook vulnerability detection agent (April 22, 2026; Python Claude Agent SDK, model `claude-opus-4-7`) records this as one row per threat, with columns for id, threat, surface, asset, impact and likelihood. Its sample run produced seven such rows, numbered T1 to T7, for the demo target `canary.c`, and pointed to line ranges like `canary.c:15-16` for bugs in the code. These rows form part 4, titled "Threats", of the code-only bootstrap threat model.